Noor leads a small engineering team and has been logging timers and token counts by hand to see what each agent job consumes.

The session object in Managed Agents on Amazon Bedrock (beta) already carries these numbers. `stats` holds timing statistics, and `usage` holds cumulative token usage for the session. The example response to Create Session (`POST /anthropic/v1/sessions`) shows the shape:

```json
"stats": {"active_seconds": 0, "duration_seconds": 0},
"usage": {
  "active_seconds": 0,
  "cache_creation": {"ephemeral_1h_input_tokens": 0, "ephemeral_5m_input_tokens": 0},
  "cache_read_input_tokens": 0,
  "input_tokens": 0,
  "list_cost": {"amount": "2500", "currency": "USD"},
  "output_tokens": 0,
  "server_tool_use": {"web_fetch_requests": 0, "web_search_requests": 3}
}
```

Noor can read input, output and cache tokens from `usage`, and web fetch and web search counts from `server_tool_use`. The `amount` in `list_cost` is a string, paired with a `currency`. Because `usage` is cumulative, adding up repeated readings of one session would overcount.